**Q: Last summer's rule of thumb was that an advisor earns back half its fee. Still safe to plan on that with Claude Opus 5.5?**

No. That figure came from one pairing on Anthropic's internal agentic-coding benchmark. In August 2026, a Claude Opus 5 executor (the model doing the task) consulted a pre-release Claude Fable 5.1 as its advisor. The executor spent $1.26 USD less per attempt than Claude Opus 5 alone at its default effort, and the consultations cost $2.47 USD, so about half was repaid.

The September 2026 runs looked different. A Claude Opus 5.5 executor at `high` effort with the released Claude Fable 5.1 spent $1.36 USD per attempt, against $1.38 USD alone at `high`. Consultations cost $1.55 USD, and almost none of that was offset.